Studio managers using a fitness-booking product see only a spinner while an agent rewrites hundreds of class descriptions. The developer hard-coded three step labels to replace it, but she has no idea whether the agent divides the work that way.

The agent runs on Claude Managed Agents (beta) with dynamic workflows, so it writes its own plan of phases for each run. The real labels arrive in the `workflow_run.created` event, which carries the name and description of the run and of every phase in it. In TypeScript:

```typescript
const stream = await client.beta.sessions.events.stream(session.id);
for await (const event of stream) {
  if (event.type === "workflow_run.created") {
    console.log(event.workflow_run_id, event);
  }
}
```

Names in this event are cut to 64 characters, so a long phase title appears shortened and any comparison against a full name has to allow for that. The event describes the run; the workflow's text is not in it.